`data` and `next_page` are the two top-level keys of a list response from the Plugins API for Claude Enterprise organizations: an array of plugin objects and a page token. Each object has `"type": "plugin"` and an `id` that starts with `plugin_`. Its other fields fall into groups:

- Naming: `name`, `display_name`, `description`
- Versions: `served_version_id`, `served_version_pinned`, `latest_version_id`, `manifest_version`
- Origin: `owner`, `marketplace_id`, `created_by`
- Installation: `organization_installation_preference`, `organization_installation_preference_inherited`
- Content: `content_scan` (`status`, `assessment`, `reason`), `components` (each with `type`, such as `skill` or `mcp_server`, plus `name` and `description`), `reach`
- Timestamps: `created_at`, `updated_at`